**How Claude Code fetches an `npm` plugin source**

An `npm` plugin source in a marketplace's `marketplace.json` makes Claude Code fetch the plugin's package with the user's npm client. The package's install scripts, such as `preinstall` or `postinstall`, never run, and the fetch doesn't install the package's dependencies. Dependencies come in a separate step: if the package has a supported lockfile beside its `package.json`, Claude Code installs those Node.js dependencies, and scripts are disabled for that step too.